**Q: I assumed the Vybit Notifications plugin for Claude has a single tool for notification logs and nothing for sounds. Is that accurate?**

That's mistaken on both counts. The plugin, which integrates Claude with the Vybit notification platform, lists four log tools and two sound tools in the Claude marketplace. The log tools are `logs_list`, `log_get`, `vybit_logs` and `subscription_logs`; a vybit, as in `vybit_logs`, is Vybit's name for a notification endpoint. The sound tools are `sounds_list` and `sound_get`. Viewing notification logs is one of the capabilities in the plugin's description, alongside triggering push notifications with custom sounds.